**Q: I run inference hooks for our Claude Enterprise org. I assumed they'd keep inspecting requests right through our switch from the chat-only to the unified HIPAA configuration. Do they?**

They don't. Inference hooks turn off when the Primary Owner applies the unified HIPAA configuration from the chat-only configuration, and requests aren't inspected while hooks are off. Decide before the move who will turn them back on right away.

An Owner restores them in two steps:

1. Open Organization settings, go to Data and privacy > Inference hooks, and turn on hooks.
2. Turn on **Enforce verdicts**.

Earlier settings aren't restored automatically, so the hooks stay off until an Owner does this.